**Checking whether cloud compute connections were turned on**

A postdoc running protein simulations asks Kwame, the research computing coordinator, whether the group is now allowed to hook up its Modal account in the standalone Claude Science desktop app. Kwame remembers a discussion about it but not the outcome.

He can answer from the Compliance API instead of asking around. `GET /v1/compliance/activities` lists activities, and a `ClaudeOrganizationSettingsUpdated` activity contains an `updates` array of setting changes. The entry with type `claude_science_modal_enabled` tracks the setting that lets members connect Modal cloud compute in the app.

```json
{
  "type": "claude_science_modal_enabled",
  "previous_value": null,
  "current_value": true
}
```

The fields `previous_value` and `current_value` are each a boolean or null. Which Modal workspaces members may connect to is tracked separately, under `claude_science_modal_workspace_allowlist_changed`.